Henrik's Model Context Protocol (MCP) server asked the client's LLM about weather in two cities and got back two requests to call his lookup tool. He has the answers and must return them.

He sends a follow-up `sampling/createMessage` request. Its `messages` hold the original user message, an `assistant` message with `tool_use` blocks, and a `user` message with `tool_result` blocks whose `toolUseId` matches a `tool_use` block's `id`. Several calls and results can share one message, and this example repeats `tools`:

```json
{
  "messages": [
    { "role": "user", "content": { "type": "text", "text": "What's the weather like in Paris and London?" } },
    { "role": "assistant", "content": [
      { "type": "tool_use", "id": "call_abc123", "name": "get_weather", "input": { "city": "Paris" } },
      { "type": "tool_use", "id": "call_def456", "name": "get_weather", "input": { "city": "London" } }
    ] },
    { "role": "user", "content": [
      { "type": "tool_result", "toolUseId": "call_abc123", "content": [{ "type": "text", "text": "Weather in Paris: 18°C, partly cloudy" }] },
      { "type": "tool_result", "toolUseId": "call_def456", "content": [{ "type": "text", "text": "Weather in London: 15°C, rainy" }] }
    ] }
  ],
  "tools": [
    {
      "name": "get_weather",
      "description": "Get current weather for a city",
      "inputSchema": {
        "type": "object",
        "properties": { "city": { "type": "string" } },
        "required": ["city"]
      }
    }
  ],
  "maxTokens": 1000
}
```

The client MUST return an error for `tools` unless `ClientCapabilities.sampling.tools` is declared. Sampling is deprecated as of protocol version 2026-07-28 (SEP-2577), remaining specified for at least twelve months.